**Questions and answers: building commerce agents with Claude**

*When did Anthropic release a blueprint for commerce agents, and what is it for?*

The announcement appeared in a changelog entry dated Sep 2, 2026. Anthropic described its purpose this way: "You can now build shopping and merchant agents from a working reference instead of from nothing."

*Is the blueprint limited to the Claude API?*

No. The Claude API is one of four places where it runs. The other three are Amazon Bedrock, Google Cloud, and Microsoft Foundry.

*What results did Anthropic cite for agents of this type?*

The Sep 2, 2026 entry reported two outcomes for retailers running shopping agents on Claude. It said that they "have seen carts up to 35% larger and shoppers 60% more likely to complete a purchase." One number describes how large carts were, and the other describes how likely shoppers were to finish buying. Both are Anthropic's statement about those retailers as of that date.

*Is there written guidance beyond the blueprint itself?*

Yes, in the form of a companion guide. It explains how to evaluate an agent, and it walks through techniques in three areas: architecture, latency, and cost. The blueprint supplies the working reference to build from, while the guide supplies the walkthrough of those techniques.